**Code sessions in WSL and the pinned proxy**

Windows Subsystem for Linux (WSL) can host a Code session of Claude Desktop on 3P. In Claude Desktop 20.24353.0 or later, the agent there (the Claude Code engine running the session) uses the pinned key, `egressProxyUrl` or `egressProxyPacUrl`, if one is set. Two exceptions apply: the WSL distribution has its own proxy setting, or the pinned proxy is at a loopback address. If the proxy intercepts TLS, install its root certificate in the distribution.